Current documentation for the Claude API can be fetched from inside a session, and one method is recommended over the rest. An agent checks whether `search_docs` and `get_doc` are available and uses them if so. It may also see `get_navigation` and `get_api_endpoint` offered beside them. All four tools come from the Claude Platform docs MCP server, the recommended way to fetch platform.claude.com docs.